**Getting a mix of 404s and 400s when bulk-adding users to Claude Enterprise groups. What do they mean?**

For `POST /v1/organizations/rbac_groups/{rbac_group_id}/members` in the Admin API, three situations produce those codes:

- **404:** the user isn't yet a member of any of your enterprise's organizations. Only existing members can be added.
- **400:** the user is already in the group. Repeating an add is rejected.
- **400:** the group has `source_type: "scim"`, meaning your identity provider provisioned it and manages its membership. Make the change there.

To tell the two 400 cases apart, retrieve the group and read its `source_type`. A bulk script can skip `scim` groups up front and list each group's current members to avoid duplicate adds.